Tier placement in a differentiated lesson is meant to be open to revision, not a standing ability track, and Anthropic's `k12-lesson-differentiation` skill makes the teacher plan say so outright: assignments can change on formative evidence from the lesson at hand. The plan also has to give the basis for the placements. A diagnostic score or a particular earlier exit ticket qualifies, as does "Default profile applied — no diagnostic data available", while empty or generic wording does not. Both statements belong in the `Flexible Grouping` section and are verified by check P8 of this k12-teacher-skills repository skill.